**Turn 200 of my tutoring app feels sloppier than turn 10. Am I imagining it?**

*It's built on the Claude API, and I resend the full history on every request.*

You aren't imagining it. Response quality degrades as a conversation grows, so an ever-longer history has a cost before it ever hits a limit. Compaction addresses this. Claude writes a summary on the server, and that summary replaces the older turns, which keeps the active context small. The same mechanism also keeps a long conversation or agent task from outgrowing the context window. The Claude API offers two kinds, compaction on demand and compaction at a token threshold, and both are in beta. Use compaction on demand wherever it is available.